A cinema listings app extracts `start_time` and `screen` from schedule notices. Two bugs turn up: "19:30" gets saved as "19", and a friendly "Note: times may change" becomes a database column.

The app uses citations in the Claude API with a one-line-per-field prompt, and the fix lies in how it reads the rebuilt lines. Skip any line lacking a colon. Split the rest at the first colon only, trim spaces from name and value, and drop names that weren't requested. Finally, confirm that each field has a value and at least one citation, because the API guarantees neither. In Python, where each line holds its text and citations:

```python
wanted = {"start_time", "screen"}
fields = {}
for line in lines:
    if ":" not in line["text"]:
        continue
    name, value = (s.strip() for s in line["text"].split(":", 1))
    if name in wanted:
        fields[name] = (value, line["citations"])
incomplete = [f for f in wanted if f not in fields or not all(fields[f])]
```